**Printing output, or nothing, from a Claude Code mod command**

Some slash commands added by a Claude Code mod report something, and others, such as one that only opens a pane, should leave the transcript untouched. The return value of the `command.run` hook decides which happens. An empty object, `{}`, produces no output. An object with a `text` field puts that string in the transcript following the plugin's name, where Claude also reads it unless the text has been hidden from Claude. The silent form in JavaScript looks like this:

```javascript
on('command.run', { command: 'standup' }, async ($, e) => {
  return {}
})
```